Defined outcomes are supported in Claude Managed Agents (beta) sessions with async tools, and their timing is tied to the turn. An outcome evaluation waits until the turn ends. A `user.define_outcome` event that you send while the session is `running` waits for the end of the turn as well. The same event sent at `requires_action` is not held: it gets a 400 error.